**Q: Does every step in a chained workflow have to be a call to Claude? Some of my steps don't seem to need a language model at all.**

They don't have to be. A chaining workflow divides a large task into sequential subtasks, and you can optionally place non-LLM processing, meaning work done without a large language model, between the tasks.

In a six-step tool that creates and posts social media videos, only three steps use Claude: selecting the most interesting topic, researching it, and writing the script. The other three are finding related trending topics on Twitter, creating the video with an AI avatar and text-to-speech, and posting the video. The gaps between steps are also where you can process or validate Claude's output before the chain continues.